`claude-security --tui`, the full-screen scan display of the Claude Security plugin for Claude Code, depends on the size of the terminal window. The minimum is 30 columns and 8 rows. A wider window changes the layout: from 94 columns upward, the map (the drawing of the code as dots) and the panels (agents, components, verifier votes and so on) appear next to each other.